# Worked Example: S3 Object Keys for Zoom Transcript, Caption, Chat and Timeline Files

The Recording & Transcription guide in the partner-built Zoom plugin for Claude (anthropics/knowledge-work-plugins) has a function, `archiveToS3(file, meetingUuid)`, that streams a Zoom recording file directly to Amazon S3. It requests `file.download_url` using axios, a Bearer token and `responseType: 'stream'`, and the resulting `response.data` becomes the upload body. Its last two lines name the stored object and upload it:

```javascript
const key = `recordings/${meetingUuid}/${file.file_type.toLowerCase()}.${file.file_extension}`;
return await uploadToS3(response.data, key);
```

Here `uploadToS3` is the guide's helper that sends a stream to S3 under a given key. The key has a fixed `recordings/` prefix, then the meeting's UUID, then a file name made of the lowercased file type, a dot and the extension.

Suppose one meeting has four non-media files, and suppose `file.file_extension` holds the extension from the guide's file types reference in lowercase with no leading dot. The template lowercases only the type, so the extension appears in the key exactly as received.

1. The TRANSCRIPT file, a JSON transcript with timestamps, is stored as `recordings/${meetingUuid}/transcript.json`.
2. The VTT file, which holds WebVTT captions, is stored as `recordings/${meetingUuid}/vtt.vtt`.
3. The CHAT file, a .txt file of chat messages, is stored as `recordings/${meetingUuid}/chat.txt`.
4. The TIMELINE file, a .json file of meeting timeline events, is stored as `recordings/${meetingUuid}/timeline.json`.

Two of these files, the transcript and the timeline, end in .json. Their keys still differ, because the file type supplies the first half of the name. All four keys begin with the same meeting prefix.